A mechanism-off run is an eval run with the tuned part of a Claude-powered app disabled, for example a memory store that the agent writes to. It reveals whether that mechanism drives the score, which should be known before hill-climbing (iterating on changes against the eval). When the score barely drops with the mechanism off, the eval is not measuring what is being tuned, and tuning will never show up in the results however much is done.